AWS customers have three routes on which Claude's streaming refusals are listed, and the routes don't all name the same APIs. A streaming refusal is the halt of a streamed response by a safety classifier. Claude Platform on AWS covers the Messages API (Available) plus Managed Agents (Beta). The remaining two routes cover the Messages API alone, as Available for all models, so handlers there watch for `stop_reason` `"refusal"` at the end of the stream. Those two routes are Amazon Bedrock and Amazon Bedrock (bedrock-runtime).